For a week, Hana has been counting braces with a home-made string routine to decide whether the JSON that Claude returns in her prompt tests is usable. The routine passes some outputs that her product catalog importer later rejects.

A code grader, which scores outputs in a prompt evaluation by checking their syntax with code, can use Python's built-in JSON parser instead. Hana imports `json` and defines a validation function:

```python
import json

def validate_json(text):
    try:
        json.loads(text.strip())
        return 10
    except json.JSONDecodeError:
        return 0
```

The function strips surrounding whitespace from the text and hands it to `json.loads()`. If parsing succeeds, the output scores 10. If `json.JSONDecodeError` is raised, it scores 0. This validator is for test cases that expect JSON; code-based grading uses separate functions for Python and for regular expressions.